Hana manages production lines at a bottling plant. One overview screen in TDengine IDMP has finally settled into a form everyone likes, and she wants to reuse it as a pattern. A second screen needs rearranging, and she wants changes to whole screens handled apart from changes to individual charts.

The `idmp-dashboard` skill in the TDengine IDMP Plugin for Claude covers these jobs. It lists dashboards and reads their details, which lets Hana find both screens and see what they contain. It updates layout and order, which handles the rearranging. It is also for templating stable dashboards, and her settled overview fits that description.

On her last concern, `idmp-dashboard` keeps the dashboard lifecycle separate from the panel lifecycle, so dashboards and panels are treated as distinct things. The skill ships in the IDMP Plugin listed on the Claude plugin marketplace.